**Q: Claude Code printed half an answer and then "The response above may be incomplete." Why didn't it just throw that away and redo the request?**

Re-sending the request could run the same tool calls twice. Claude Code appends this notice when a streaming request fails partway through, after Claude has completed a block of text or a tool call, or has started one after finishing its thinking. At that point it keeps the output Claude completed instead of discarding the turn. The words before the notice name the cause, for example:

```text
API Error: Connection lost mid-response. The response above may be incomplete.
```

In an interactive session, reply with `continue`.